Chameleon Control is a plugin in the Claude marketplace for people who use Chameleon Admin. With it, a user can ask Claude about the buildings, apartments and controllers that they manage in Chameleon Admin. The plugin is read-only, so it answers questions about those items without changing them. It is meant for Chameleon customers in the European Union.